Every time Tomás re-checks his rewritten invoicing job against the old program, some stranger input exposes another mismatch. He fixes it, checks again, and a new one appears. He needs to know when to stop.

The code-modernization plugin for Claude Code met the same pattern in its AWS CardDemo trial, a COBOL-to-Java rewrite where five independent checks in a row each found something the tests had missed. Its README concludes that what ends such a loop is a person deciding which inputs are in scope. The plugin's verify command, `modernize-verify <name>`, now reads that scope from the intent given to the front-door command:

```
/code-modernization:modernize
```

That command writes his answers to `INTENT.md`, which every later command reads. The verify step invents malformed records, for instance, when the user asked for exact behavior, quirks included.